**If Claude tags a week "flexible," is it safe to move?**

*Claude graphed my syllabus and marked several weeks as flexible. I'm taking that as a green light to shuffle them. Any reason not to?*

Check first. The locked and flexible tags in Claude's syllabus graph are its own reading of the dependencies, drawn from standard textbook orderings and prerequisite logic. Your course may contain links that this generic read misses. A week marked flexible could introduce a concept you build on in discussion, or a later problem set might assume students have covered it. Go through the tags before reordering anything, and wherever you would tag a week differently, your course-specific knowledge is the better guide.